A product-description generator for an online shop is already wired to OpenAI. Its developer wants to see how Claude handles the same prompts this afternoon, without first rewriting the client code.

The Claude API offers an OpenAI-compatible endpoint, launched on February 27, 2025, for testing Claude models inside existing OpenAI integrations. Only three values change: the API key, the base URL and the model name. The developer supplies a Claude API key, points the base URL at the compatible endpoint and names a Claude model.

This compatibility layer supports core chat completions functionality. A prompt-in, description-out generator fits that scope. For anything beyond it, the OpenAI SDK compatibility page in the Claude documentation is the place to check.